**`result` values on `span.outcome_evaluation_end` (Claude Managed Agents, beta)**

`result` is the verdict of an outcome evaluation cycle in the Claude API's Managed Agents beta. Only `needs_revision` (criteria not met) leads to another cycle. The other four values are terminal:

- `satisfied`: criteria met; the session goes idle.
- `max_iterations_reached`: the evaluation budget is exhausted with criteria still unmet; one final acknowledgment turn follows before the session goes idle, with no further evaluation.
- `failed`: the grader determined the rubric does not apply to the deliverables.
- `interrupted`: the user sent an interrupt while evaluation was in progress.